An omitted `fallback_has_prefill_claim` in a refusal's `stop_details` still allows the continuation, the first fallback credit retry, which sends the refused partial response and the credit token to another model (Claude Platform beta, `fallback-credit-2026-07-01`). Some cloud platforms can leave the flag out, so its absence is not read as a no. Only an explicit `false` skips the step. In this Python check, `details` is `response.stop_details` and `continuation` builds an assistant message from the partial content:

```python
if details.fallback_has_prefill_claim is not False:
    attempts.append(([*messages, continuation(response.content)], token))
```